**Beta tool runner defaults for message threads**

The beta tool runner in Claude's SDKs has two thread-related defaults. It runs on a message thread (beta), so later turns send only new messages. And when it creates that thread itself, it uses `continue_unthreaded`, meaning it proceeds without `thread` after a `thread_unsupported_request` error. The thread can be turned off when the runner is created:

```python
tool_runner(..., thread=False)
```

```typescript
toolRunner({ ..., thread: false })
```

The first form is Python and the second is TypeScript.